Only one of the two messages that **Refresh** shows when it doesn't link a Claude Platform organization comes with advice to try again later: “No Claude Platform organization was found for this account”. In the Verification Portal, refreshing the linked cloud account again in a few minutes applies when you created the organization recently. The other message, which says that the organization is already managed under another Verification Portal profile, is handled by an admin sign-in or by Anthropic support.